# How to follow an MCP directory listing from draft to publication

An organization's listing in the MCP (Model Context Protocol) directory leaves a trail in the Compliance API activity feed. Request the four types that describe it:

```
GET /v1/compliance/activities?activity_types[]=mcp_directory_server_created&activity_types[]=mcp_directory_server_updated&activity_types[]=mcp_directory_server_published&activity_types[]=mcp_directory_server_deleted
```

Keep paging until `has_more` is `false`, then group the results by `mcp_directory_server_id`, which all four types carry.

1. **Locate the draft.** `mcp_directory_server_created` marks the moment the organization created a draft listing.
2. **Read the changes.** Each `mcp_directory_server_updated` activity has an `action` field. Its values are `edited`, `submitted`, `pending_edit_discarded`, `credential_set`, `credential_rotated`, `credential_cleared` and `unspecified`, and more may be added over time. The first three describe the editing and review path.
3. **Find the submission.** An `action` of `submitted` means that a draft listing was sent for review.
4. **Confirm publication.** `mcp_directory_server_published` records the organization publishing its approved listing. Besides the ID, it supplies the listing's display name in `mcp_directory_server_name`.
5. **Interpret edits with care.** `edited` means that the listing, or the information kept for its review, was saved. Most edits to a published listing then wait for review, so a saved edit is not proof that the public listing changed. If the organization discards an edit that was not yet published, the action is `pending_edit_discarded`.
6. **Check for removal.** `mcp_directory_server_deleted` shows that the organization deleted the listing.